After a weekend cleanup of old resources, a mobile game studio's daily player-feedback digest stopped arriving. The on-call dashboard says only "job failed", and the developer wants it to name the likely culprit.

The digest is a scheduled deployment in Claude Managed Agents (beta), and every trigger attempt writes a `deployment_run` record with either a `session_id` or an `error.type`. Example values of `error.type` are:

- `environment_archived_error`
- `agent_archived_error`
- `vault_not_found_error`
- `session_rate_limited_error`

The first three point at the environment, the agent and the vault (a credential store), so they tell the studio which resource to check after the cleanup. The fourth points at rate limiting on sessions. These four are examples, so the dashboard should also display any other value as it arrives. The records come from `GET /v1/deployment_runs?deployment_id=...`, sent with `anthropic-beta: managed-agents-2026-04-01`.